**What exactly counts as "covered content" for Access Transparency? Is it everything we send to Anthropic?**

It is narrower than that. Access Transparency records human views by Anthropic personnel of prompt and response content sent through the Claude Messages API or Claude Code sessions. Two lists then limit that scope.

The first concerns APIs and features: only those that zero data retention (ZDR) covers are included. The feature eligibility table in Anthropic's data retention guide marks them as ZDR eligible. The second concerns products and platforms: only those shown as covered in Access Transparency's Surface eligibility table are included.

Explicit exclusions apply as well. Examples are the Files API, the Message Batches API, Amazon Bedrock and the Claude consumer plans.